Kenji is wiring Claude into a small greenhouse dashboard in Python. He can see that a response asks for a tool, but he doesn't yet know how to tell which function Claude wants or what arguments to give it.

The tool use block in a Claude API response carries everything he needs. If `tool_request` is one such block, `tool_request.name` is the tool Claude chose, `tool_request.input` holds the arguments, and `tool_request.id` identifies this particular request. His application does the actual running by passing the name and input to its own code:

```python
tool_output = run_tool(tool_request.name, tool_request.input)
```

`run_tool` is a function Kenji writes that picks the right implementation for the name. He keeps `tool_request.id` for the reply, where it becomes the `tool_use_id` of the tool result block sent back to Claude.